Turning dynamic workflows off early is what preserves an easy rollback on a self-hosted Claude Managed Agents server. Dynamic workflows (beta) run agent-written scripts in the background, and disabling them before any workflow run occurs prevents the first run. After a first run, even one that failed, going back to a release that predates the feature means restoring a backup taken before that run. Changes made after that backup are lost.